A plant manager asks the in-house lawyer whether a line lead is owed overtime and gets the reply he always gets: it depends. He still has a payroll deadline and no answer.

Anthropic's wage-hour-qa skill, part of the employment-legal plugin in the anthropics/claude-for-legal repository, starts from the premise that "It depends" is true but unhelpful. Its stated purpose is to produce a jurisdiction-specific answer grounded in researched, cited primary sources, and to flag a question when it is close enough to need human judgment.

The skill does not state rules from memory, and it gives a reason: wage-and-hour thresholds, exemption criteria and final-pay timing change frequently and vary meaningfully by state. For the lawyer, that means Claude researches the rule for the line lead's state before stating it.